The lead of an open-source charting library wants two approvals on everything except the `docs` folder, and he doesn't want to list every other folder by name. Claude Approvals handles this with a `!` pattern in a rule's `paths`, the list of changed files that the rule matches, in `.claude/approvals.yml`.

`"!docs/**"` takes the matching files out of that rule only. Other rules in the file still match them, so he gives the docs a rule of their own:

```yaml
# under rules
  - purpose: "A code change takes two people."
    paths: ["**", "!docs/**"]
    verdict: { claude: comments, seats: 2 }
  - purpose: "A docs change takes one person."
    paths: ["docs/**"]
    verdict: { claude: comments, seats: 1 }
```

A rule needs at least one pattern with no `!`, which is why `"**"` sits beside the exclusion. The double quotes matter as well: Approvals refuses a file that has an unquoted `!` item.